A browser extension helps front-end developers with framework questions, and its users mostly ask about releases from late summer 2026. The author assumes that the highest-priced model must also know the most recent material, so he leans toward Claude Fable 5.2.

Price is the wrong column to read. The relevant one is the reliable knowledge cutoff, the date through which a model's knowledge is most extensive and reliable. Claude Opus 5.6 and Claude Sonnet 5.6 reach October 2026. Claude Fable 5.2, Claude Haiku 5.5 and the legacy Claude Opus 5.5 have a cutoff of June 2026.

August and September 2026 lie inside the reliable range of Claude Opus 5.6 and Claude Sonnet 5.6 and after that of the other three. For recency alone, those two models suit the extension, at $4 / $20 and $2 / $10 per million input / output tokens respectively.